**What makes a chat count as a session in the Claude Enterprise Analytics API now?**

Under the rule Anthropic announced on Nov 20, 2026, the trigger is a successful action by Claude inside the chat. A chat in Chat and Cowork unified counts as a session from the first time each UTC day that Claude successfully runs a Bash command, creates a file, or edits a file in that chat. It keeps counting as a session until that UTC day ends. For example, if Claude first edits a file in a chat at 14:00 UTC, the chat counts as a session from then until the end of that UTC day. The rule is rolling out gradually, and each chat keeps the old rule until it switches.